**`deny_message` compared with the server's denial text**

`deny_message` belongs to client-side denials in Claude Managed Agents. It travels on a `user.tool_confirmation` event with `"result": "deny"`, and the agent gets it as the rejected tool result, so it can adjust its approach.

```json
{ "type": "user.tool_confirmation", "tool_use_id": "sevt_def456", "result": "deny", "deny_message": "Read .env.example instead" }
```

The other kind of denial comes from the server, when the `auto` permission policy evaluates a call as high-risk. There the agent receives the error result `Permission to use {tool_name} has been denied.` with `is_error: true`.